**Q: Quick audit question: we have a Claude workspace where Anthropic manages the storage. Do I mark it as EFS in our inventory?**

Mark it as not on EFS. Enterprise Frontier Safeguards (EFS), currently in beta, is Zero Data Retention (ZDR) for eligible organizations, which means Anthropic doesn't retain prompts and responses. On Anthropic-managed storage, Anthropic does keep copies of the workspace's prompts and responses. Those copies are encrypted, but they are still stored by Anthropic, and that is the reason the workspace falls outside EFS.

The storage type therefore settles the question for your inventory. EFS includes customer-owned storage, where Sealed Safety Data is written to storage your organization owns, and a workspace using Anthropic-managed storage isn't an EFS workspace.